The API keys resource in the Claude API's beta organization API groups six endpoints under the path `/v1/organizations/api_keys`. They are List API Keys, Retrieve API Key, Update API Key, Enable API Key, Disable API Key and Revoke API Key. List and Retrieve use GET, while the other four use POST.

```
GET  /v1/organizations/api_keys
GET  /v1/organizations/api_keys/{api_key_id}
POST /v1/organizations/api_keys/{api_key_id}
POST /v1/organizations/api_keys/{api_key_id}/enable
POST /v1/organizations/api_keys/{api_key_id}/disable
POST /v1/organizations/api_keys/{api_key_id}/revoke
```